When TypeScript complains about importing the CSS of the Zoom Video SDK UI Toolkit, the preferred remedy is a global `*.css` module declaration, set up as part of the project's TS/CSS handling. Silencing the error with `@ts-ignore` is acceptable only in throwaway demos. If the complaint concerns the config object's type instead, declaring it as `any` (`const config: any`) resolves it. Both remedies come from the common-issues table of `ui-toolkit/web`, a skill in the Zoom plugin.

```typescript
declare module "*.css";
```